Model prompts, model responses, tool inputs and tool outputs are the four things that count as content in spans exported to an Anthropic telemetry destination. These are what the per-span byte limit measures. That limit appears in the Anthropic Terraform provider's `anthropic_telemetry_destination` data source under the name `traces.max_content_bytes`.